**How do I cancel a Message Batch from Go?**

*I submitted a batch with the wrong prompt. What's the call to stop it, and what goes in the last argument if I have no options to set?*

Call `Cancel` on the batches service of the Claude Go SDK, giving it the context, the batch ID and an empty `MessageBatchCancelParams{}` struct:

```go
canceled, err := client.Messages.Batches.Cancel(ctx, batch.ID, anthropic.MessageBatchCancelParams{})
if err != nil {
    log.Fatal(err)
}
```

The third argument stays even though it has nothing in it. In the Message Batches API, which processes Messages API requests asynchronously, the Go service methods take a params struct after the batch ID whether or not you fill it in. `Get` follows the same pattern with `anthropic.MessageBatchGetParams{}`. Here `batch` is the value you got back when you created the batch.